**Listing the read-only Safety Cases routes**

*I'm writing a permissions cheat sheet for our team. What are the GET routes of the Safety Cases API on Claude Models on Google Cloud (Anthropic managed), and what does each need?*

There are four, each tied to one IAM permission:

```
GET /v1/compliance/review/cases         complianceReviewCases.list
GET /v1/compliance/review/cases/{id}    complianceReviewCases.get
GET /v1/compliance/review/notices       complianceReviewNotices.list
GET /v1/compliance/review/items/{id}    complianceReviewItems.get
```

Your cheat sheet should carry three notes. The permissions reach every workspace in the organization. Of the predefined roles, just `roles/claude.admin` includes them, so Claude User and Claude Viewer can't call these routes. Google Cloud records the calls in Data Access audit logs, and those logs are off by default, so you have to turn them on to get a record.